**An auto mode block that retrying cannot clear**

One kind of auto mode denial in Claude Code comes back however often you try, because its cause is earlier conversation content and not the action. Auto mode passes the conversation to its classifier, and an API safety filter stops that request. There are two ways out: begin a new conversation that leaves out the triggering content, or, when working interactively, change permission mode and approve the action at the prompt. The message reads:

```text
Auto mode could not evaluate this action and is blocking it for safety — a safety check separate from auto mode blocked this request because of earlier conversation content — it isn't about the action itself — run with --debug for details
```